When a Zoom Video SDK developer wants to detect screen sharing, take a snapshot or get errors and logs while using the UI Toolkit, the advice is to confirm the versions of both the Toolkit and the SDK. The answer should also separate what the Toolkit abstracts from what needs underlying SDK APIs. This pattern appears under "UI Toolkit Questions" in "Forum-Derived Top Questions (Video SDK)", a reference in the Zoom plugin of Anthropic's knowledge-work-plugins repository.